**PHP SDK, Managed Agents: what do I pass as `agent` when creating a session, and can I specify the version?**

The Anthropic PHP SDK lets a Claude Managed Agents session point to its agent with a bare ID or with a typed object. The short form is the ID alone:

```php
$session = $client->beta->sessions->create(
    agent: $agent->id,
    environmentID: $environment->id,
);
```

Agents are versioned, and the typed form lets you name the version alongside the ID. Build it with `BetaManagedAgentsAgentParams::with(id: $agent->id, version: $agent->version)` and pass the result as `agent`. Written that way, without a `type:` argument, the `::with()` call assumes PHP SDK 1.0.0 or later. In both cases `$agent` is an existing agent returned by the beta call `$client->beta->agents->create()`.